**Briefing: the eval-driven agent development session at Code with Claude**

Anthropic's Code with Claude listing includes a San Francisco session on eval-driven agent development. An eval, short for evaluation, is a way of scoring what an AI system produces, and the session description opens on that subject. It calls "Build better evals" the most repeated advice in AI engineering, then names the case it considers difficult: "The hard part is doing it when the output is a slide deck."

The session is listed as a 45-minute exercise in which attendees do the building themselves. According to the listing, they wire up a Managed Agent that generates slide decks, score that agent against SlidesBench, and iterate the prompt based on what fails. The prompt is the part that gets revised, and the failures that show up in scoring determine the revisions.

The description also states what attendees are meant to take away. It says they will leave knowing how to turn "this looks bad" into a number they can move. "This looks bad" is a reaction to a deck, while a number is something that can be checked again after the prompt changes. The listing adds that attendees will have a working eval loop to prove it.